**Building bespoke agents for frontline workforce management**

Customers of Fountain who want agents of their own can build and test them with any Claude model, adding further agentic capabilities with Sonnet and Opus, according to Anthropic's case study on the frontline workforce management company. The capability that supports these customer-generated agents, one of three through which Claude powers the platform, is Fountain Agent Studio.